**How do I find out when Google Drive got turned on for our org?**

*I'm fairly new to this API, so the exact event name would help.*

The event is `claude_gdrive_integration_created`. Request `GET /v1/compliance/activities`, the Claude Compliance API activity feed, and give that name in the `activity_types[]` parameter. Each result is a `ClaudeGdriveIntegrationCreated` object, meaning a Google Drive integration was enabled for the organization. The object always includes `integration_id`, the integration's tagged ID, which looks like "claude_sync_source_01HX...". That prefix isn't unique to Drive, since GitHub integration IDs follow the same pattern, so rely on the activity's type to identify Google Drive events.